A two-person IT team at a publishing house wants one central place to control how Claude Desktop connects to the company's inference provider. Neither of them has time to maintain device profiles or keep another server running.

The Enterprise Admin Console suits them. It is one of three ways to deliver the configuration for Claude Desktop on third-party (3P), and it fits organizations that want central management without operating MDM profiles or a server. Anthropic hosts the console, and administrators edit settings in a browser.

One condition applies: users must be able to sign in to Claude Desktop with a Claude account tied to their work email. To get started, the team contacts its Anthropic representative to have an organization provisioned. After that, an administrator saves a configuration in the console, and editors install the app and sign in.